**What does `DANGEROUSLY_OMIT_AUTH` really turn off? And does setting it to `false` count as "set"?**

In MCP Inspector v2, this setting removes the backend's API token guard entirely:

```
DANGEROUSLY_OMIT_AUTH=true
```

With the guard gone, anything able to reach the port can spawn processes as you and make use of any OAuth token the Inspector is holding. As for values, exactly two disable auth: `true` and `1`. Every other value leaves the token check active, so `DANGEROUSLY_OMIT_AUTH=false` keeps you protected. Never use the variable together with a non-loopback bind, because that hands those capabilities to other machines.